A retired schoolteacher is hosting three generations of her family for a holiday weekend and wants something everyone can play at the table, with the grandchildren, the dog and the old lake cabin all turning up in it. She has no experience writing rules and worries that whatever she invents will fall apart after two rounds.

Board Game Design, a plugin listed in the Claude marketplace, is meant for this job: making a board or card game about one's family, friends or an idea. Its listing says the result includes the rules, the board and the cards, that it is tested in 2,000 simulated games, and that it comes ready to print. To get it, she opens claude.com/marketplace/plugins/board-game-design and selects "Add to Claude."